A routine in Claude Code is an automation that the user configures once. The configuration includes a prompt, a repo and connectors. After setup, there are three ways to run it: on a schedule, from an API call, or in response to an event. Anthropic introduced routines in research preview on April 14, 2026.